**Course updates in Claude Academy**

A course update in Claude Academy leaves earlier work in place. Quizzes already passed stay passed, and a completion badge already earned stays valid; an update never takes one back. A finished course doesn't need to be redone unless Anthropic announces otherwise. Learners who are partway through when the update lands may occasionally see new or changed lessons or quizzes to finish before their badge is issued, but they never start over.